**Is `cleared` the only event that ends an attestation?**

*I close out an attestation in my tracker whenever I see `cleared`. Some that have ended still look open on my side.*

Your tracker is missing `lapsed`. Two `action` values on the Compliance API's `org_security_control_attestation_updated` activity mark the end of a Security posture attestation, and they look different:

| `action` | Cause | `actor` type | `status` |
| --- | --- | --- | --- |
| `cleared` | A person cleared it | `user_actor` | Absent |
| `lapsed` | It ended automatically | `system_actor` | The value that ended |

A `cleared` activity also has no `review_date`. Since `lapsed` still carries a `status`, decide on `action` and not on whether `status` is present. Even with both handled, the Activity Feed does not record every ending.